Native OpenTelemetry tracing was added to `@anthropic-ai/bedrock-sdk`, Anthropic's TypeScript Bedrock SDK, in version 0.35.0 (2026-10-14). If an app registers a global tracer provider, the SDK creates spans with that provider after the upgrade, and those spans are exported along with the app's other traces. Requests also get trace context headers from the global propagator. There are two ways to disable it. One is to pass this option to the client:

```ts
openTelemetry: false
```

The other is to set this variable:

```sh
ANTHROPIC_OPEN_TELEMETRY=false
```